**I'd like to add my own field, say a "reason" string, to the inputs Claude sends for text editor commands. How do I customize that tool's schema?**

You can't change it. Anthropic's text editor tool on the Claude API is schema-less: other tools need an input schema from you to describe their arguments, but here the schema is built into Claude's model and can't be modified. That also means you have none to write. The definition for Claude 4 and later models is:

```python
tools=[{"type": "text_editor_20250728", "name": "str_replace_based_edit_tool"}]
```

The commands (`view`, `str_replace`, `create`, `insert`) and their parameters come with the tool. The definition does accept an optional `max_characters` setting, which controls truncation when viewing large files and is only compatible with `text_editor_20250728` and later versions.